The `fallbacks` list asks for server-side fallback, a feature Claude Haiku 5.5 doesn't have, so including the list returns HTTP 400. The `computer_20250124` tool type is a second thing to remove for this model: on the Claude API and Google Cloud, a `tools` entry of that type is also a 400. Claude Haiku 5.5 should get the newer computer tool type:

```json
{"tools": [{"type": "computer_toolset_20260801"}]}
```